A marketing agency runs a content agent on the Claude Agent SDK with several third-party plugins and skills installed. Elodie, who administers it, is preparing a usage dashboard and wants the exported data to leave out those add-on names. She has turned on no content logging and had planned to strip the names with a filter rule of her own.

The Agent SDK offers a setting for this. `OTEL_LOG_TOOL_DETAILS=0` also hides third-party plugin and skill names in the `plugin.name` and `skill.name` OpenTelemetry attributes. The explicit `0` is a step beyond leaving the variable unset.

Elodie sets it in the container environment so that every `query()` call picks it up with no code change. For a single agent, she could set it in `ClaudeAgentOptions.env` (Python) or `options.env` (TypeScript). The opposite value, `OTEL_LOG_TOOL_DETAILS=1`, adds tool input arguments and real names to the export.